A support agent built on the Claude API might be deep into a long session where the last two exchanges contain exact code the user is still editing. Summarizing everything would paraphrase that code. The better fit is to summarize only the earlier part and resend the newest exchanges verbatim behind the summary, accepting that they still occupy their full size and that a larger verbatim portion means smaller savings. This beta technique is called keep-tail compaction, and it requires the `compact-2026-09-04` beta header.